To find the reconciling items between the general ledger (GL) and another set of balances, whether those come from a subledger, a bank or a third party, users of the Finance plugin for Claude run this command:

```
/reconciliation
```

It sets the GL balances beside the other figures, compares them and points out the items that reconcile them. Review by qualified financial professionals is advised before any result is used in reporting or filings.